A freelance developer gave an agent a PDF receipt and a code repository, and she can no longer remember at which paths the agent sees them or which branch it has.

The `resources` array of the Managed Agents session answers this. The Claude API's beta Get Session endpoint, `GET /v1/sessions/{session_id}`, returns it, and each resource has an ID such as `sesrsc_...` and a `mount_path`. The example shows two types (timestamps omitted):

```json
"resources": [
  {
    "id": "sesrsc_011CZkZBJq5dWxk9fVLNcPht",
    "file_id": "file_011CNha8iCJcU1wXNR6q4V8w",
    "mount_path": "/uploads/receipt.pdf",
    "type": "file"
  },
  {
    "id": "sesrsc_011CZkZCKr6eXym1gWMPdQiu",
    "mount_path": "/workspace/example-repo",
    "type": "github_repository",
    "url": "https://github.com/example-org/example-repo",
    "checkout": { "name": "main", "type": "branch" }
  }
]
```

A `file` resource carries a `file_id`, while a `github_repository` resource carries a `url` and a `checkout`. Here the repository is on the `main` branch and mounted at `/workspace/example-repo`, with the receipt at `/uploads/receipt.pdf`.